**Q: Which Caffeine connector tools deal with projects and workspaces? Exact names, please.**

The Caffeine connector for Claude, which links Claude to the Caffeine AI app builder, has seven project and workspace tools:

- `caffeine_create_project`
- `caffeine_delete_project`
- `caffeine_list_projects`
- `caffeine_list_workspaces`
- `caffeine_show_project`
- `caffeine_show_project_preview`
- `caffeine_go_live`

Caffeine's marketplace listing says the connector lets Claude preview each draft and manage every project in one place. A caffeine.ai account is required. Read-only actions run seamlessly, and anything that creates, changes, or deletes a project always asks first.